A code review bot lets each customer pick a Claude model. The developer sees that some models reason before answering on their own, while others answer straight away unless asked. He has begun a lookup table that builds a different request for each kind.

One request shape covers both. Setting the Messages API `thinking` parameter to `{"type": "adaptive"}` selects adaptive thinking, in which Claude determines per request whether to think and for how long. The same request works on models that think by default and on models that think only when asked, as long as the model supports the feature.

```python
response = client.messages.create(
    model=chosen_model,
    max_tokens=16000,
    thinking={"type": "adaptive"},
    messages=[{"role": "user", "content": prompt}],
)
```

In this Python SDK call, `client` is `anthropic.Anthropic()` and `chosen_model` is a supported ID such as `claude-opus-5-6` or `claude-sonnet-4-6`.